**Q: I've used Claude Code for a while and want the typecheck enforced, not left to Claude's judgment. Is a Stop hook an absolute guarantee?**

It's enforced by Claude Code, the harness, rather than by the model, but it has exceptions. A `Stop` hook runs your script whenever Claude tries to end its turn, and exit code 2 sends Claude back to work. In `.claude/settings.json`:

```json
{
  "hooks": {
    "Stop": [
      {
        "hooks": [
          { "type": "command", "command": "pnpm tsc --noEmit 1>&2 || exit 2" }
        ]
      }
    ]
  }
}
```

One exception is the block limit: after eight blocked stops in a row with no tool call between them, Claude Code overrides the next block and ends the turn. Another exception is structured output that matches your schema.